Every item on a hiring rubric should be one the business owner could defend aloud to an applicant who did not get the job. Applied to a commercial service tech opening at an invented company, that test leaves no place for a degree, for "professional appearance," or for a minimum-years threshold that would shut out a strong tech with two years of experience. The worked example showing these omissions is found in the rubric reference of hiring-screener, a skill in Anthropic's Small Business plugin.